The retry loop of the Anthropic PHP SDK encloses middleware, the code registered to run around HTTP requests. Each HTTP attempt therefore triggers the middleware once, and a retry triggers it again. Within an attempt, the `$next` closure returns a response whatever the HTTP status is. The SDK's typed exceptions are thrown only after the entire chain has returned, leaving a middleware free to look at a 4xx or 5xx response or to substitute another.

```php
$middleware = function (RequestInterface $request, \Closure $next): ResponseInterface {
    $response = $next($request); // also returns for 4xx and 5xx

    return $response;
};
```